**The shared 10-minute wait for subagent chains in `claude -p`**

One 10-minute wait covers a background subagent together with the subagents it is waiting on. This rule arrived in Claude Code 2.1.328 and applies to `claude -p` when `CLAUDE_CODE_FORK_SUBAGENT=0` is set. Under that setting the release also made waiting for one's own subagents the default for subagents in VS Code, desktop, the Agent SDK and `claude -p`. A chain that needs more than the 10 minutes is handled by raising the environment variable `CLAUDE_CODE_PRINT_BG_WAIT_CEILING_MS`.